Each morning before the ovens are lit, a bakery chain's scheduled script should start containers for whatever ordering jobs are waiting and then exit. The first draft counts empty responses to decide when to quit, and it asks for a five-second wait.

Two options on the work poller for self-hosted Claude Managed Agents replace that logic. With `drain=True`, polling ends as soon as the queue holds no more work. The wait is governed by `block_ms`, which accepts 1 to 999 only, so 5000 is out of range; `None` makes the poll non-blocking. In the Python SDK:

```python
async for work in client.beta.environments.work.poller(
    environment_id=environment_id,
    environment_key=environment_key,
    drain=True,
    block_ms=None,
    auto_stop=False,  # the container owns the stop call
):
    ...
```

In the Go SDK, the same settings are written `Drain: true` and `BlockMs: param.Null[int64]()`.